**I'm new to Zoom's REST API. Which calls do the basics, like listing, creating, editing and removing users?**

Five operations in the Zoom Users API handle core user management, as listed in the Zoom plugin's reference in Anthropic's knowledge-work-plugins repository. Two work on the `/users` collection and three on a single user identified by `{userId}`. The last column below is the operation ID, the name given to each operation.

```
GET     /users            List users      users
POST    /users            Create users    userCreate
GET     /users/{userId}   Get a user      user
PATCH   /users/{userId}   Update a user   userUpdate
DELETE  /users/{userId}   Delete a user   userDelete
```

Watch the two similar IDs: `users` lists users, while `user` gets one. The base URL is `https://api.zoom.us/v2`.